# How to Implement a Custom Video Source with the Zoom Video SDK for Windows

This procedure follows the interfaces listed in the Windows API reference of the partner-built Zoom plugin, published in anthropics/knowledge-work-plugins.

1. **Derive from `IZoomVideoSDKVideoSource`.** All five callbacks are pure virtual: `onInitialize`, `onPropertyChange`, `onStartSend`, `onStopSend` and `onUninitialized`.
2. **Keep the sender.** `onInitialize` supplies an `IZoomVideoSDKVideoSender*`, a list of supported `VideoSourceCapability` values and a suggested capability. `onPropertyChange` passes a list and a suggestion but no sender.
3. **Pick an overload of `sendVideoFrame`.** One takes a single frame buffer, and the other takes separate Y, U and V buffers. Each also needs width, height, frameLength and rotation.
4. **Check the result.** Both overloads return `ZoomVideoSDKErrors`.

```cpp
class MySource : public IZoomVideoSDKVideoSource {
    IZoomVideoSDKVideoSender* sender_ = nullptr;
public:
    void onInitialize(IZoomVideoSDKVideoSender* sender,
                      IVideoSDKVector<VideoSourceCapability>* supportCapList,
                      VideoSourceCapability& suggestCap) override { sender_ = sender; }
    void onPropertyChange(IVideoSDKVector<VideoSourceCapability>* supportCapList,
                          VideoSourceCapability suggestCap) override {}
    void onStartSend() override {}
    void onStopSend() override {}
    void onUninitialized() override { sender_ = nullptr; }

    ZoomVideoSDKErrors push(char* frameBuffer, int width, int height,
                            int frameLength, int rotation) {
        return sender_->sendVideoFrame(frameBuffer, width, height, frameLength, rotation);
    }
};
```

Every enum name begins with `ZoomVideoSDKErrors_`. Zero is `Success`. The other general codes are `Wrong_Usage` (1), `Internal_Error` (2), `Uninitialize` (3), `Memory_Error` (4), `Load_Module_Error` (5), `UnLoad_Module_Error` (6), `Invalid_Parameter` (7), `Call_Too_Frequently` (8), `No_Impl` (9), `Dont_Support_Feature` (10) and `Unknown` (100). The enum's video entries are `Session_Video_Error` (5001) and `Session_Video_Device_Error` (5002), and `Dont_Support_Multi_Stream_Video_User` has the value 7001.